# Agent actions and human oversight at Chatbase

Chatbase is a platform for AI-driven customer service that relies on Claude to help businesses respond instantly and personally over web chat, WhatsApp, Slack and Instagram. Its purpose is to let service teams automate routine inquiries without giving up their brand voice or professional standards. The agents are placed where customers already are: Instagram, Messenger and WhatsApp are among the consumer-facing (B2C) channels, while a Slack integration serves business (B2B) customers.

An agent on Chatbase can do more than reply to messages. Because the platform integrates with business systems through APIs, agents are able to take direct actions. Stripe is the example given in Anthropic's case study on Chatbase: through that integration an agent can check the status of an order, check invoices and process a refund. For sensitive operations, human oversight is an option.

This arrangement, in which a person oversees what the AI does, is what the case study calls a human-in-the-loop approach. When the case study was published, Chatbase was streamlining it so that oversight could happen efficiently through simple one-click confirmations. The company was also working, in collaboration with Anthropic, on more sophisticated ways to evaluate and optimize AI interactions.

Founder Yasser Elsaid explained the continuing role of people in these words: "You need humans for the human aspect. Customers want to know there is a human on the other side they can reach if they need to."